Elation Health moved its Clinical Insights chart summary feature to Claude on a short schedule. A small engineering group had Claude wired into internal builds in three days, reusing the existing chart-search and Clinical Insights infrastructure. In several places the team was able to simplify prompts and remove workaround logic it had introduced for other model providers. Elation then rolled the Claude-backed version out to 100% of users over roughly two weeks, without disrupting clinician workflows.